**`environments.create` returned an `env_...` ID but nothing for my worker to log in with. What did I miss?**

The key is a separate step. After creating a self-hosted environment for Claude Managed Agents, open that environment's page in the Console and choose "Generate environment key". You get an `sk-ant-oat01-...` value to supply as `ANTHROPIC_ENVIRONMENT_KEY`. Its scope is the work queue of that single environment, so a second environment needs its own key.

Put the value in a secrets manager. If it is ever exposed, rotate it, because Anthropic cannot fast-revoke a leaked environment key.

Two platforms differ: Console-generated environment keys don't work on Claude Platform on AWS (use AWS IAM SigV4 or an AWS-Console-generated API key) or on Claude Models on Google Cloud (Anthropic managed), where workers use Google Cloud credentials.